**Python example for rotating the API key on a Claude Tag bearer credential?**

A `bearer` credential holds an API key or token that Claude Tag sends in an HTTP header. In the Claude Tag API (beta, Claude Enterprise only), call `update` with the credential's `apc_` ID, the `capp_` ID of the Bundle that holds it, and a new `auth` object:

```python
import os
import anthropic

client = anthropic.Anthropic()
secret = os.environ["NEW_BILLING_API_KEY"]

credential = client.beta.organization.claude_tag.bundles.credentials.update(
    "apc_01SvpyRQK3nN6eH9uhRA7n1q",
    bundle_id="capp_011CZkZjLP1cWxj5EtMmdgbq",
    auth={
        "type": "bearer",
        "headers": [{"name": "Authorization", "value": f"Bearer {secret}"}],
    },
)

print(credential.id)
```

Include every header the credential needs, not only the one whose value changed. The Enterprise Admin API key in `ANTHROPIC_API_KEY` must have the `write:claude_tag` scope.